A logistics company connects its internal shipment-tracking MCP server to Claude through an MCP tunnel in Claude Enterprise. The tunnel was first set up with a server certificate issued by the setup component. Now the infrastructure team wants to issue that certificate from its own certificate authority (CA), and an engineer is looking for the way to switch.

The choice between these approaches is the tunnel's certificate option, and it is changed by replacement. The team adds a second install of the tunnel stack that uses the new option, following the Helm or Docker Compose setup. Once that install passes the setup page's tool call test, the team removes the first install. After moving to its own certificates, the team must handle renewal itself: no job renews a server certificate that you issued, and requests fail when it expires.